Priya runs operations at a small logistics firm, and a colleague has suggested adding a plugin called Clawifi to the team's Claude setup. Before she looks any further, she wants two plain answers: which company built it, and whether Anthropic has put any mark on it.

Both answers appear on the plugin's page in the Claude marketplace, at https://claude.com/marketplace/plugins/clawifi. The maker of Clawifi is given as ReARC Labs Inc., and the listing carries the label "Anthropic verified". These are two separate pieces of information. The "Made by" line names ReARC Labs Inc. as the company behind the plugin, while the label is a marking shown on the listing. Priya can therefore tell her colleague that Clawifi is a ReARC Labs Inc. plugin, listed in the Claude marketplace and marked "Anthropic verified".